**Two failure modes in CI incident detection at Anthropic**

Sachin Malhotra, an Anthropic CI engineer, named two failure modes that previously affected incident detection in his August 18, 2026 article on Claude Tag. First, humans find it hard to set perfect rules with perfect thresholds, especially without enough data to analyze traffic patterns. Second was alert fatigue, the tedium of checking and vetting every alert that fires. For the first problem, the team has Claude analyze data and incoming alerts during a new service's first few days, suggesting additional rules and fine-tuning any that are overly broad or narrow.